**Q: Should I give the Claude sidebar in Google Docs click-by-click instructions? Also, how do I make it focus on one paragraph?**

Step-by-step instructions aren't needed. Claude for Google Workspace, the beta extension for Google Docs, Sheets, and Slides, works best when you state the outcome you want and let Claude figure out the steps. A request such as "Rewrite the executive summary so it leads with the recommendation and fits in one paragraph" describes the result without dictating the method. To point Claude at a specific part of the file, select it before you send the message: text in Docs, cells in Sheets, or a slide in Slides. Claude reads whatever you have selected along with the relevant parts of the open file.